A frontend engineer at an event venue embeds a seating widget served from another domain. Shared browsing with agents works on the main page but fails inside that frame.

The Zoom Cobrowse SDK doesn't work in cross-origin iframes unless its loader snippet is injected into each one. Same-origin iframes need no extra setup. The `zoom-cobrowse-sdk` skill in the partner-built Zoom plugin (anthropics/knowledge-work-plugins) gives this snippet:

```html
<script>
const ZOOM_SDK_KEY = "YOUR_SDK_KEY_HERE";

(function(r,a,b,f,c,d){r[f]=r[f]||{init:function(){r.ZoomCobrowseSDKInitArgs=arguments}};
var fragment=a.createDocumentFragment();function loadJs(url) {c=a.createElement(b);d=a.getElementsByTagName(b)[0];c.async=false;c.src=url;fragment.appendChild(c);};
loadJs('https://us01-zcb.zoom.us/static/resource/sdk/${ZOOM_SDK_KEY}/js');d.parentNode.insertBefore(fragment,d);})(window,document,'script','ZoomCobrowseSDK');
</script>
```

The snippet defines the global `ZoomCobrowseSDK` and loads the script from `https://us01-zcb.zoom.us/static/resource/sdk/${ZOOM_SDK_KEY}/js`, where the placeholder stands for the SDK Key. She adds it to the seating widget's page and leaves her same-origin frames unchanged.